**Why would I list my `ant` profiles before signing in as an admin for the Claude Admin API? Seems like a skippable step.**

You need that list to get back to where you started. Running `ant auth login --profile admin --admin` makes `admin` the CLI's active profile, and your other shells use the active profile as well. Until you switch back, clients in those shells that rely on it, including the `ant` CLI, can run as an admin.

`ant profile list` marks the active profile with an asterisk. Note its name before signing in and reactivate it when the admin work is finished:

```bash
ant profile list
# sign in and do the admin work, then, if the active profile was default:
ant profile activate default
```